# Troubleshooting: Opus 5.6 and fast mode in Claude Code

Fast mode is a Claude Code configuration, toggled with `/fast`, that makes supported models respond faster at a higher cost per token. On the Anthropic API, subscription plans included, it isn't generally available for Opus 5.6, which explains the first three symptoms below.

**`/fast` shows ON, but Opus 5.6 responds at its usual pace.**
A selected Opus 5.6 runs at standard speed regardless of what the toggle displays. To get fast mode back, change models:

```
/model claude-opus-5-5
```

**A new session opened on Opus 5.5 although your default is Opus 5.6.**
This is intended while fast mode is on. When your account's default model or your saved `opus` alias would have started you on Opus 5.6, terminal, VS Code and Agent SDK sessions start on Opus 5.5 instead and are charged at fast mode pricing. That lasts until you select Opus 5.6 yourself.

**A background session stayed on Opus 5.6.**
Background sessions are the exception: they make no switch to Opus 5.5, so Opus 5.6 works at standard speed there.

**Fast mode charges began partway through an Opus 5.6 session.**
Following a flagged request, Claude Code can move the session off Opus 5.6 and onto a model that has fast mode, Opus 5 for example. If the toggle is on, the turns after that move can be billed at fast mode pricing.

**`/fast` is refused with "is not in your organization's allowed models".**
Your organization's `availableModels` allowlist leaves out the model that `/fast` would switch you to. Move to an allowed model that supports fast mode first. From such a session, `/fast` turns fast mode on for the current model and changes nothing else about your model choice.